A finance analyst at a furniture retailer keeps running into the same trouble: the sales team and the operations team each report a different revenue figure, because each calculates it in its own way. She wants to ask questions of the company's data with everyone working from one agreed meaning for each number, and she wants her weekly reports to show current figures.

One plugin in the Claude marketplace that addresses this is Motley, made by Motley Stories AG and marked as Anthropic verified. According to its listing, Motley lets users query their business data through a semantic layer, meaning a set of shared metric definitions. Her questions would pass through those common definitions instead of each team's private formula. The listing also says that Motley powers reports, dashboards, and automations with live data, which covers her weekly reports. Its page is at https://claude.com/marketplace/plugins/motley.